A dashboard at a subtitle-translation studio records one charge per film, yet a single translation on `claude-sonnet-5-5` sometimes takes several calls to finish, a few of them repeated after failures. The developer wants the dashboard to reflect what is really billed.

Those calls use Resumable Messages, a Claude Platform beta (header `resumption-2026-10-08`) in which one turn can run across multiple requests. The feature's pricing sets how the requests of a turn are billed, so the dashboard should track each request, grouped by turn.

Retries belong in that count. When a resuming request fails with a 429 error, a 5xx error, or a stream `error` event, or its response never arrives, the fix is to send it again with the same token. The API bills every retry that it serves. Each served retry also generates new output and can run server tools again.